**Apart from picking the wrong SDK, what else do people tend to get wrong when they build a Zoom meeting integration?**

The `/build-zoom-meeting-app` skill, part of the partner-built Zoom plugin for Claude in anthropics/knowledge-work-plugins, names two more common mistakes besides using the Video SDK for normal meeting embeds. One is mixing resource-management APIs into the core join flow without reason. The words "without reason" matter, since the warning targets unjustified mixing. The other is skipping platform-specific SDK constraints until too late. The skill's own workflow has Claude pull in the relevant platform references at step three, right after routing to the Meeting SDK.